**Q: How do I get page two of the per-user cost report?**

Look at `has_more` in the response from the legacy Claude Enterprise endpoint `GET /v1/organizations/analytics/user_cost_report`. When it is true, send the `next_page` value back as the `page` parameter and leave every other parameter unchanged. The cursor is opaque, so pass it along as received. On the last page `has_more` is false and `next_page` is null.

```bash
curl -G https://api.anthropic.com/v1/organizations/analytics/user_cost_report \
    -H 'anthropic-version: 2026-10-21' \
    -H "Authorization: Bearer $ANTHROPIC_API_KEY" \
    -d 'starting_at=2026-09-01T00:00:00Z' \
    --data-urlencode "page=$NEXT_PAGE"
```

Here `$NEXT_PAGE` holds the previous response's `next_page`. A cursor can expire after a data refresh, which produces HTTP 410 and means restarting from the first page.